**Claude Tag rollout order: default off first, or approved channels first?**

*I figured switching Claude off by default only affects Slack channels it joins in the future, so I'd lock things down today and enable the approved channels afterward. Fine?*

That assumption is mistaken. The steps that turn Claude Tag off by default also turn Claude off in Slack channels that are in use right now, so teams working with Claude could lose it until you catch up.

Reverse your plan. First turn Claude on in every approved channel, by setting `enabled` (`Enabled` in C# and Go) to `true` through the Claude Tag API, which is in beta for Claude Enterprise organizations only. After that, ask an organization owner to turn off the **Enable Claude Tag in Slack** default in claude.ai.